`{"type": "allow"}` and `{"type": "automatic"}` are example values for two Claude Tag settings of a Slack workspace: the first is shown for `guest_policy` and the second for `reply_mode`. They appear next to `enabled`, `environment_id`, `instructions` and `model`. All six sit inside the `settings` object of the example response from Update Slack Workspace, the beta Claude API endpoint `POST /v1/organizations/claude_tag/slack_workspaces/{id}`.